The `AnthropicBedrockMantle` client in Anthropic's Python SDK, used for Claude in Amazon Bedrock, locates your AWS credentials on its own. That includes the short-lived credentials from an IAM Identity Center sign-in, such as the ones the AWS CLI holds after `aws sso login`. No key goes in your code, so the client can be created with just a Region:

```python
from anthropic import AnthropicBedrockMantle

client = AnthropicBedrockMantle(aws_region="us-east-1")
```